Match recaps stopped generating for one amateur league on a sports-statistics app, right after the league's customer ID was added to its Claude requests. The response is a `400` of type `invalid_request_error`, and the on-call developer needs a list of suspects.

The ID names a user profile, Anthropic's record for one end customer, and the check on it can fail in cases such as these:

1. **Malformed ID.** Confirm the value is the `uprof_` ID returned at creation, not the app's own league ID.
2. **Different organizations.** Outside Microsoft Foundry, the request came from an organization other than the user profile's. If both are yours, your Anthropic account team can have one share its user profiles with the other.
3. **Unlinked Foundry organization.** On a Microsoft Foundry deployment hosted on Anthropic, the organization holding the Foundry resource isn't linked to the one that created the user profile.